**Can any developer submit a mod to Anthropic's directory?**

*I'd like strangers to be able to install my Claude Code mod. I assumed I could just submit it to Anthropic like any open listing.*

Only under one condition: Anthropic's directory accepts a mod solely from a Verified organization. If you qualify, you can submit the plugin there. If you don't, a second route to a public audience remains, which is to list the mod in your own marketplace and make that marketplace's repository public. A mod is a plugin, so people install and update it with the `/plugin` commands. Before publishing by either route, run `claude plugin validate` on the mod's directory, and avoid a manifest `name` reserved for Anthropic's plugins, such as one beginning with `claude-`.